Outside developers keep emailing Amara, who maintains a weather data service, with the same questions. How do they log in, what does this failure mean, and why did they get only part of the results? She decides to write a proper reference and needs to know what belongs in it.

For API documentation, the `documentation` skill in Anthropic's Engineering plugin lists four items. One is an endpoint reference with request/response examples. Another is authentication and error codes, which answers her users' questions about logging in and failures. The third is rate limits and pagination, the place to explain results that arrive in pages. The fourth is SDK examples. The two kinds of examples fit the skill's principle "show, don't tell". Amara can use the four items as her headings and fill each one from her inbox of questions.